A site reliability engineer wants Datadog to notify the on-call channel when a value runs too high, and he would like to test his definition before it goes live. The datadog-api skill's reference in Anthropic's claude-tag-plugins repository covers both steps. A monitor is created with `POST /api/v1/monitor` and a body like this:

```json
{"type":"metric alert","query":"avg(last_5m):...> 0.8","name":"...","message":"@slack-oncall","options":{"thresholds":{"critical":0.8,"warning":0.6},"notify_no_data":false,"renotify_interval":0}}
```

The body holds `type`, `query`, `name`, `message` and `options`, which here contain `thresholds`, `notify_no_data` and `renotify_interval`. To test first, he sends the same body to `POST /api/v1/monitor/validate`, which validates it without creating a monitor. If he later wants to rename the monitor or reword its message, `PUT /api/v1/monitor/{id}` updates it with a partial body, so he sends only the fields that he is changing.